`--user-profile-id` is the CLI flag that filters an External Storage listing by customer. External Storage is the Admin API's name for buckets registered for Enterprise Frontier Safeguards (EFS), listed by `GET /v1/organizations/external_storage`, where the filter is `user_profile_ids[]` with up to 10 IDs. The SDK equivalents are:

- Python, TypeScript, Ruby: `user_profile_ids`
- Java: `.addUserProfileId()`
- Rust: `.user_profile_ids()`
- Go: `UserProfileIDs`
- C#: `UserProfileIds`
- PHP: `userProfileIDs`